# How to roll out unified Claude in a Claude Enterprise organization

Unified Claude merges chat and Cowork into one experience, controlled by the setting **Chat and Cowork unified**. These steps don't apply to organizations using zero data retention for Claude Code, the HIPAA-ready configuration, or customer-managed encryption keys, where it isn't yet available.

**First, find your dates.** Your general availability email gives a default-on date and a cutoff, and you plan backward from them. Taking no action means unified Claude turns on by default. If your security review won't be finished, select **Keep disabled** in Organization settings > Capabilities.

1. **Start the security review.** It takes the longest, so it goes first. Share the admin setup guide and security best practices with IT, security and procurement. A review of Cowork in the cloud that is already underway carries over.
2. **Check settings.** Go through the organization's settings before anyone gets access.
3. **Pilot during the review.** Do this only where your security team can accept the risk, and keep the test group small.
   - Move everyone outside the pilot, except Owners and Admins, to a custom role that keeps their current access but not Chat and Cowork unified.
   - Give Chat and Cowork unified to the pilot role.
   - Turn it on in Organization settings > Capabilities.
   - Brief your helpdesk first, then use feedback to adjust settings and starter prompts.
4. **Extend to the whole organization.** Once the security review clears, give Chat and Cowork unified to the remaining roles. Send the announcement a few days before.

Choose pilot members with care: anyone removed from the pilot later keeps their moved chats as read-only.